`ecommerce-analyst` is included in Windsor.ai for E-commerce, a plugin listed in the Claude marketplace. The listing describes it as an e-commerce analyst for Windsor.ai, meant for multi-step work across Shopify, Amazon Seller Central, WooCommerce, BigCommerce, Klaviyo and Google Merchant Center. Diagnosing a drop in sales is one example that the listing gives of such work.